**Q: I spotted something called Eulerian Marketing Platform in the Claude marketplace. What is it, and what would I use it for?**

A: Eulerian Marketing Platform is an MCP integration that connects Claude directly to your Eulerian Technologies account. Once it is connected, you can ask Claude about your Eulerian data in plain English. Its marketplace page, at claude.com/marketplace/plugins/eulerian-marketing-platform, names four main subjects for those questions: analytics, multi-touch attribution, audience segments and campaign activation. The listing describes the result as "conversational access to the full suite of Eulerian's marketing analytics, attribution, and activation tools." The page has an "Add to Claude" link for adding the integration.